To make its requests self-explanatory, a bicycle-repair help bot's developer hard-coded `"effort": "high"` into every Messages API call, assuming this only spelled out what Claude already did. The bot runs on Claude Haiku 5.5, so the edit raised the level.

The effort parameter controls how many tokens Claude spends on a response, and its default depends on the model. Claude Opus 5.6, Claude Opus 5.5, Claude Sonnet 5.6 and Claude Haiku 5.5 default to `medium` in the Messages API. Every other model that supports effort defaults to `high`.

Writing out a model's own default behaves exactly like omitting the parameter. To keep the original behavior on Claude Haiku 5.5 while staying explicit, the developer sends this in the Python SDK:

```python
output_config={"effort": "medium"}
```